A colleague's values file worked elsewhere, so an engineer at a concert-seating startup plans to reuse it with new addresses. Her cluster differs in one way: Amazon VPC CNI enforces its network policy. She is turning on `gateway` egress mode for self-hosted Claude Managed Agents on Kubernetes, which routes sandbox traffic through the `cma-egress` proxy.

For such a cluster, `egress.gateway.apiServerCIDRs` in `cma-values.yaml` draws on two commands:

```bash
kubectl get endpoints kubernetes -n default
kubectl get service kubernetes -n default
```

The first prints the API endpoint's addresses, which the list needs as usual. The second shows the `kubernetes` Service, whose `CLUSTER-IP` she adds as an extra entry with a `/32` suffix. She also leaves `apiServerPort` at `443`. The usual rule of setting `egress.gateway.apiServerPort` when the endpoint uses another port doesn't apply when Amazon VPC CNI enforces network policy.